Before a school district rolls out Claude Desktop on 3P to its office staff, Tomás, the systems administrator, wants proof that the LLM gateway he inherited isn't quietly altering what passes through it. Reading its configuration files hasn't convinced him.

A direct comparison settles the question. He takes one request as the gateway received it from the session and the same request as the gateway sent it to the provider, then lines up the `system`, `tools`, and `messages` fields of the two. Their content should be identical. The single allowed difference is the `cache_control` markers, the prompt caching breakpoints that sessions send with each turn.

The check matters on models with preserved thinking, where the provider ties every thinking block to the content before it and can reject a request if that content has changed. Any other difference Tomás finds is a transformation to remove.